Runs of Anthropic's sector-research Managed Agent can be kicked off from a research-queue event or fanned out across a coverage map, according to the agent's README in the anthropics/financial-services repository. For examples of the steering events that drive those runs, the README points to `steering-examples.json`, a file shipped with the `market-researcher` managed-agent template in `managed-agent-cookbooks/market-researcher`.